**Q: If I send a view-only link to my Claude 3D design, nobody can get a file out of it, right?**

Don't count on that. You share a Claude 3D Builds design (beta on Pro, Max, and Ultra plans) by clicking "Share," the same way you share any artifact. Someone with view-only access or a public link can't export your design directly. However, a viewer who has 3D Builds may be able to duplicate it, and they could then change or export their own copy. View-only access and public links block direct export of your design, but they may not stop a file being made from a duplicate.